Regulatory compliance and internal validation both depend on being able to trace a summarized result back to the raw experimental data behind it. Claude preserves that trail by looking up real entry IDs in Benchling's database and returning them as links that can be clicked. A user with the Benchling connector triggers this by asking Claude to "link all my notebook entries."